Running the apply again, from the same folder and with the same values, sets a Google Cloud Storage bucket's default key back after it was changed. This is the fix for customer-owned storage in Enterprise Frontier Safeguards (beta), where the setup file defines that key. Check that the plan destroys nothing, and once the key is restored, send the Admin API attach request again. Keep the other key enabled, since objects written under it stay encrypted with it.